**An undocumented requirement of the Zoom Windows SDK**

A developer looking in the Zoom SDK documentation for the need to run a message pump, the loop that processes Windows messages and thereby delivers callbacks, will not find it mentioned, by the account of one guide. Only the Windows SDK is affected, apps with an existing message loop work fine, the samples do use a pump though in patterns that can be hard to spot, and the knowledge is assumed of Windows developers. These four explanations appear in the Zoom plugin's Windows message loop guide in anthropics/knowledge-work-plugins.